**`destructiveHint` (Claude Agent SDK tool annotation)**

`destructiveHint` is a Boolean annotation on a custom tool in the Claude Agent SDK, and it states that the tool may perform destructive updates. The default is `true`, with one exception. For a tool whose `permission_policy` is `always_ask` (a TypeScript-only field, Agent SDK v0.3.301 or later, that stops `allowedTools` from approving the tool's calls), an unset `destructiveHint` counts as `false`. Set it to `true` explicitly on every such tool.

```typescript
// fifth argument to tool()
{ annotations: { destructiveHint: true } }
```